# How to handle capabilities when building an MCP client (version `2026-07-28`)

In the Model Context Protocol (MCP), a client is the component that a host application creates to communicate with one server. Clients and servers declare the features they support, called capabilities. These steps apply to specification version `2026-07-28`.

1. **Treat every request as standalone.** This version of MCP is stateless. Each request is self-contained, so the client attaches the protocol version and its capabilities every time it sends one.

2. **Put client capabilities in the right place.** They go in `_meta.io.modelcontextprotocol/clientCapabilities`. Elicitation handling, in which the server asks for user input through the client, is one capability a client declares there.

3. **Decide whether to discover first.** A client may call `server/discover` ahead of any other request. The server answers with the versions it supports and with its capabilities, for example tool support, resource subscriptions and prompt templates. The call is optional and is useful when the client wants to know these things up front. Calling it does not remove the duty in step 1: later requests still carry version and capabilities.

4. **Use only what has been declared.** A capability unlocks particular protocol features on a per-request basis. A server has to advertise the features it implements, and invoking a tool requires that the server has declared tool capabilities.

5. **Keep to the declarations on both sides.** The client and the server must each respect declared capabilities for the whole interaction.

As an example, a client for a database server calls `server/discover`, sees tool support in the reply, and then sends a tool request whose `_meta` again holds the version and the client's capabilities.